Rolling back is a reflex for the operations lead at an online furniture marketplace: when a deploy looks shaky, he returns to yesterday's revision. Today's deploy replaces a leaked credential for Claude's route to the catalog tools, and that habit would be a mistake.

On a Helm install of a Claude Enterprise MCP tunnel where you store the connect token yourself, replacing a leaked token means switching to a new Secret:

1. Record the old name from `tunnel.connectTokenSecret` in your values.
2. Create a new Secret that holds the new connect token.
3. Set `tunnel.connectTokenSecret` to the new name.
4. Apply the change, then wait until no old pod is left and each new pod is Ready.

The old Secret holds the leaked token, so he must never set its name again or roll back to a revision that names it.